One Claude call from a logistics dashboard took far longer than usual last night. Dmitri wants to ask Anthropic support about it, but all he noted was a rough timestamp. His backend also mixes traffic from several workspaces.

The correlation attributes on the Anthropic Python SDK's OpenTelemetry spans help with both problems. A span is the timed record of one request. Its `anthropic.request.id` attribute holds the `request-id` response header, a value like `req_011Cg1MqD5J9qv8hW8Nr9hJ6`, and that is what he quotes to support. Joining on the same attribute pairs the SDK's CLIENT span with the Claude API's SERVER span for that request. Those server spans exist on the Claude API only and arrive through a destination registered in the Console. To split traffic per workspace in the shared backend, he groups by `anthropic.organization.id` and `anthropic.workspace.id`. Both SDK and API spans are in beta, so names can change.